Leadership at a furniture manufacturer has agreed that Claude conversations should be kept for three months, and Mei, who holds the Owner role, has been told to make it happen.

Custom data retention controls on the Claude Enterprise plan handle this in three steps. First, Mei logs in to her Owner Enterprise plan account. Next, she sets the desired retention period, which must be at least 30 days; three months counts as 90 days. Finally, she saves the changes. The last step has an immediate effect: any data outside the new period is deleted upon saving and cannot be recovered. A Primary Owner could carry out the same steps. Until a period is set, the organization's data is retained indefinitely.